**Worked example: tracing a ping through the Zoom Video SDK command channel**

This trace uses the Windows C++ sample code from the Zoom plugin in Anthropic's knowledge-work-plugins repository. Suppose participant A sends the text `ping` over the command channel, which carries custom data between participants, and participant B runs the sample delegate.

B's delegate derives from `IZoomVideoSDKDelegate`. It overrides one callback for incoming commands and another for the channel's connection result, and forwards both to a helper class, `CommandHandler`, which stores the connection result as its connected flag.

```cpp
void onCommandReceived(IZoomVideoSDKUser* sender, const zchar_t* strCmd) override {
    m_cmdHandler->OnCommandReceived(sender, strCmd);
}

void onCommandChannelConnectResult(bool isSuccess) override {
    m_cmdHandler->OnConnectResult(isSuccess);
}
```

When `ping` arrives, `CommandHandler::OnCommandReceived` first returns without acting if the sender or the command is null. Otherwise it converts the `const zchar_t*` into a `std::wstring`, logs it along with `sender->getUserName()`, and calls the registered message handler if one is set. In the sample, that handler calls `HandleCommand`:

```cpp
if (cmd == L"ping") {
    m_cmdHandler->SendToUser(sender, L"pong");
}
else if (cmd.find(L"action:") == 0) {
    // Handle action command
    std::wstring action = cmd.substr(7);
    ProcessAction(action);
}
```

The reply `pong` goes only to A, because `SendToUser` calls `m_cmdChannel->sendCommand(user, command.c_str())` with A's `IZoomVideoSDKUser*`. Had the command begun with `action:`, the delegate would have taken `cmd.substr(7)` as the action.

Broadcasting differs in one argument. In `onSessionJoin()` the delegate greets every participant with `SendToAll(L"hello")`, and `SendToAll` passes a null user: `m_cmdChannel->sendCommand(nullptr, command.c_str())`.